# How to Meet the Requirements of the Common Room Plugin

The Common Room plugin for Claude lives at `partner-built/common-room` in Anthropic's knowledge-work-plugins GitHub repository. It supplies go-to-market workflows that run from account and contact research, prospecting, outreach and call prep through watchlists, contact actions and weekly briefings to manager reporting and ROI attribution. Different skills depend on different connections, so work through these steps.

1. **Connect and authenticate the Common Room MCP server.** Its address is `mcp.commonroom.io/mcp`. This step is mandatory, because the server is the primary data source for everything the plugin does.

2. **Decide on a calendar connector.** It is optional. With it, `call-prep` and `weekly-prep-brief` look up meetings automatically. Without it, both skills ask you for the meeting details.

3. **Decide on a conversation intelligence connector.** This one is optional too. It gives `call-prep` Zoom or Gong transcripts for logging calls, and the skill asks for your notes if none is connected.

4. **Ask a workspace admin to enable actions.** Sequence enrollment, call lists and CRM export must be turned on under Settings → OAuth clients → Allowed actions.

5. **Map Salesforce opportunities into Common Room** if you plan to use `roi-attribution`. That skill begins by agreeing with you what pipeline, won and "touched" mean. It then counts Salesforce outcomes and attributes them to rep activity by account or contact. It is meant to label correlation honestly, and it can save the attributed accounts as a segment.